Kustomize manages every workload at a wine distributor, including the piece that connects Claude to the inventory service, which someone installed under a custom name. The engineer doing the update finds commands written for other tools and wonders which to copy.

The upgrade steps for an MCP tunnel in Claude Enterprise follow these conventions unless a step says otherwise:

- Helm commands use `values.yaml` and the name `mcp-tunnel`.
- Docker Compose commands run in the install's deployment directory.
- An install with another install name uses that name in place of `mcp-tunnel` in each step and command, including related procedures that the steps point to.
- Argo CD and `kubectl apply` users, Kustomize included, follow the Helm instructions wherever their tool has none of its own.

So this engineer follows the Helm path and substitutes the distributor's install name everywhere `mcp-tunnel` appears.